Three Claude models power a school's homework-feedback portal: `claude-haiku-4-5-20251001`, `claude-sonnet-4-6` and `claude-opus-4-8`. The administrator set one calendar reminder, for the name with a date in it, reasoning that the other two will stay available indefinitely.

All three need tracking. Each Claude model ID has a deprecation and retirement schedule of its own, and this holds for dated and dateless IDs alike.

A missing date says nothing about lifespan. From the 4.6 generation onward, a dateless ID is a single fixed snapshot, and the guarantee that its model stays constant runs for the lifetime of that ID.

The schedules are also distinct from one another, so the timeline for Claude Sonnet 4.6 does not tell the administrator the timeline for Claude Opus 4.8. The practical setup is one reminder per model ID in use.